**I'm new to equity research. What do the "implied growth" and "market cap" checks in the initiating-coverage skill actually ask?**

Both are sanity checks in Task 3, the valuation step of the initiating-coverage skill in Anthropic's anthropics/financial-services repository. The implied growth check starts from the current share price. It asks what growth the market is pricing in at that price, then whether that growth is reasonable given the company's trajectory. The market cap reasonableness check looks at the total market capitalization and asks whether it makes sense given the company's size and its peers. It also asks whether the company would be too large or too small relative to its industry.